**If Claude is working with Rillet, where do its answers come from? I assume it's using our actual financial data, and that a person is still in charge.**

Both assumptions match what Rillet's Claude Marketplace listing says. Rillet is an agentic ERP (enterprise resource planning system), and Claude connects to it directly. That connection supplies AI agents with the context and the tools they need to reason, carry out accounting workflows of several steps, and take action. The listing states that every answer and every action is grounded in four things belonging to your company: its live ledger, its transactions, its contracts and its accounting policies. It also says that humans retain control.